Suppose a developer sends a request to the Claude API, gets a connection error, and wants to rule out local causes one by one. Among the things to eliminate is a VPN: the request should be run again with no VPN active. That step is recommended because a connection error usually signals an issue on the developer's end, potentially tied to their VPN, firewall or network.